**What are the digits in Go tool struct names?** *I'm hunting for the memory and web fetch tools in the Anthropic Go SDK and only find types with long numbers in them. Are those internal?*

Those are the types that you are meant to use. Structs for Anthropic-defined tools, the tools whose definitions come from Anthropic, follow one naming pattern: the name carries a version suffix and ends in `Param`. The memory tool is `MemoryTool20250818Param`, and web fetch is `WebFetchTool20260318Param`. The same pattern gives `WebSearchTool20260318Param` and `ToolBash20250124Param`. To send one in a request, wrap it in `ToolUnionParam` using the matching `Of*` field.

```go
memory := &anthropic.MemoryTool20250818Param{}
fetch := &anthropic.WebFetchTool20260318Param{}
```